Reviewing a draft valuation, a senior analyst sees a row of yearly cash figures and wants to trace how operating profit turned into them.

In the valuation workflow (Task 3) of the initiating-coverage skill, in Anthropic's anthropics/financial-services repository, that row is unlevered free cash flow (FCF). It is extracted from the DCF Inputs tab of the financial model built in Task 2, for each year from 2025E to 2029E, and it is built in this order:

```
EBIT
× (1 - Tax Rate)
= NOPAT
+ D&A
- CapEx
- Chg in NWC
= Unlevered FCF
```

EBIT is taxed to give NOPAT, net operating profit after tax. Depreciation and amortization (D&A) is added, then capital expenditure (CapEx) and the change in net working capital (NWC) are subtracted. The analyst can open the DCF Inputs tab and recompute any year line by line.